# Code review: replying to tool events in Claude Managed Agents

A pull request adds two Python helpers to an application on Claude Managed Agents (beta). The session does not use a `self_hosted` environment.

```python
REPLY_TYPE = {
    "agent.custom_tool_use": "user.tool_result",
    "agent.tool_use": "user.tool_result",
}

def quote_for_user_event(agent_blocks):
    return list(agent_blocks)
```

**Comment 1: the custom tool reply has the wrong type.** `agent.custom_tool_use` means the agent called one of our own tools. When that call is allowed, the response is a `user.custom_tool_result` event.

**Comment 2: remove the second mapping.** `user.tool_result` applies only to sessions with `self_hosted` environments, where the integration is responsible for `agent_toolset` results. Even there, the SDK helpers and CLI send those results automatically.

**Comment 3: the quoting helper can cause a 400 error.** Agent message content may contain `{"type": "redacted"}`, a placeholder for content withheld by Anthropic model policy. Such blocks belong only in content that the platform emits, and the API rejects a user event containing one. The block has no field besides `type`, so it offers nothing to forward.

The revised version follows.

```python
REPLY_TYPE = {
    "agent.custom_tool_use": "user.custom_tool_result",
}

def quote_for_user_event(agent_blocks):
    # agent_blocks: content blocks as plain dicts
    return [b for b in agent_blocks if b["type"] != "redacted"]
```

The table names only the result event. The caller should send it only for allowed calls, and an approval or denial required by a permission policy travels separately as `user.tool_confirmation`.